# Build log: a parcel tracking tool in Java

The goal was to let Claude Opus 5.6 answer parcel questions through the tool runner, the beta helper in Anthropic's Java SDK that executes tools and manages the conversation.

**Input class.** Jackson's annotations (`com.fasterxml.jackson.annotation`) carry the wording that Claude reads. The class-level text becomes the tool's `description`, and the field-level text describes that property in `input_schema`.

```java
@JsonClassDescription("Look up the status of a parcel")
static class TrackParcel {
    @JsonPropertyDescription("The parcel's tracking code")
    public String code;
}

static class ParcelService {
    String status(String code) {
        return "{\"status\": \"in transit\"}";
    }
}
```

**Tool and runner.**

```java
AnthropicClient client = AnthropicOkHttpClient.fromEnv();
ParcelService parcels = new ParcelService();

BetaRunnableTool trackParcel = BetaRunnableTool.of(
    TrackParcel.class,
    input -> BetaToolResultBlockParam.Content.ofString(
        parcels.status(input.code)));

BetaToolRunner runner = client.beta()
    .messages()
    .toolRunner(MessageCreateParams.builder()
        .model(Model.CLAUDE_OPUS_5_6)
        .maxTokens(1024)
        .addUserMessage("Where is parcel ZX81?")
        .addTool(trackParcel)
        .build());

for (BetaMessage message : runner) {
    IO.println(message);
}
```

**Notes from the work.**

- A first draft copied `new BetaRunnableTool(definition: [...], run: ...)` from a colleague's script. That constructor belongs to the PHP SDK's class in `Anthropic\Lib\Tools`. Java's type lives in `com.anthropic.helpers` and is built with `BetaRunnableTool.of`.
- `ParcelService` stands in for an existing wrapper. The lambda captures `parcels` and calls it directly.
- The service's JSON string is wrapped in `ofString()`, because the lambda has to produce a `BetaToolResultBlockParam.Content`. A numeric result would first pass through `String.valueOf(...)`.
- `addTool` attaches the tool to the request builder, and the resulting `BetaToolRunner` is consumed with for-each.
- Imports: `com.anthropic.models.beta.messages.MessageCreateParams` and `com.anthropic.models.messages.Model`.